**Ending a replay on every turn**

Sometimes the Claude API might be unable to store a conversation as a message thread (beta). The symptom is a cycle: the SDK thread helper replays the full conversation in a create request, and the very next continue request fails with `thread_not_found` again. By default the helper keeps replaying, turn after turn. You can make it give up the `thread` parameter at that repeated error instead. To get this behavior, create the helper with `unsupported_request_behavior` (the Python spelling) set to `continue_unthreaded`.